**I'm an Admin in our Claude organization. Why can't I pair Slack for Claude Tag?**

*I assumed Admin covered all of the setup.*

The built-in Admin role doesn't cover it. For Claude Tag, which puts Claude in your team's Slack channels on Team and Enterprise plans, an Admin can't pair a workspace, manage access bundles, or open the Activity page or memory files. Those need an Owner of the Claude organization that holds the pairing. Spend limits are also out of an Admin's reach: an Owner sets them on the Usage page.

Enterprise has one exception here. A Claude Tag admin, meaning a member whose custom role has the `Claude Tag Admin` permission, can also manage access bundles. Pairing a workspace stays with an Owner even then.